**Q: Is auto-pagination in the Anthropic Python SDK special to Message Batches, or can I count on it elsewhere?**

It applies to any `list()` call in the SDK. Auto-pagination means that a `for` loop over the object returned by `list()` keeps going through all pages, with no paging code from you. Message Batches are one example:

```python
for batch in client.messages.batches.list(limit=20):
    print(batch.id, batch.processing_status)
```

One pitfall comes with it: the returned object also has a `.data` attribute, which holds the items of the current page only. If you index into `.data` while wanting the full set, you miss everything on later pages. Loop over the return value itself for the complete listing, and keep `.data` for cases in which you mean to handle a single page.